How Claude Code handles a dropped connection depends on how far the response had progressed. While no part of it is complete, thinking included, the request is sent again with exponential backoff and the turn carries on, even if partial text was already streaming. Once thinking has finished but no text or tool call has begun, Claude Code makes at most two rapid re-sends instead. If the connection still drops at that stage, the turn ends with `Connection lost before a response was produced`.